**Load testing in the MCP Inspector**

Load testing is an MCP (Model Context Protocol) Inspector feature that takes one of the Inspector's own connections, aims it at a server and keeps calling. The target is either a single tool or a weighted mix of tools, resources and prompts, called repeatedly and concurrently. Because the run uses the Inspector's connection, the transport, headers and OAuth do not have to be rebuilt in a separate script. At the end of the run, the Inspector produces one summary of latency and error rate.